Release manager Oyelaran is preparing a freeze and wants to tell which agent deployments follow a named line of development and which are pinned to one exact snapshot of the code.

The Anthropic Terraform provider's `anthropic_beta_deployments` data source reports this for Claude Managed Agents deployments. A GitHub repository attached to a deployment's sessions shows up under `items.resources.github_repository`, and its `checkout` attribute, the branch or commit to check out, has two nested forms:

- `branch`, whose `name` string is the branch name to check out (`items.resources.github_repository.checkout.branch`)
- `commit`, whose `sha` string is the full commit SHA to check out (`items.resources.github_repository.checkout.commit`)

Both are read-only. Oyelaran lists deployments that show `branch` in one column with the `name`, and those that show `commit` in another with the full `sha`. Without a chosen checkout, the repository's default branch applies.